The `request-id` response header is what to give your Anthropic representative if the Claude Compliance API keeps answering `Local sessions are not available.` Escalation is the second step, though. When every call to the local session endpoints (for sessions on users' machines) returns that 404, the list call included, first leave your queued session IDs in place and try again on the next scheduled run, because the condition can be temporary.